Curtis Salinas, Head of Business Technology at Harvey, was quoted in Anthropic's December 10, 2026 announcement about Claude Duet, its proactive agent for work. He called it "the closest thing I've had to a chief of staff who never clocks out." Salinas said that it reads everything, flags what needs him, and does the prep before he asks. In his words, "The time savings are nice, but the real change is coverage."